`session.thread_status_running` means that a session thread began executing in Claude Managed Agents (beta). Every session emits it for the primary thread, and in multiagent sessions the transitions of child threads are cross-posted to the primary stream as well. `session.thread_status_idle` includes a `stop_reason` and says that the thread finished its turn and awaits input. `session.thread_status_rescheduled` indicates a transient error that the thread is retrying automatically.